**Anthropic's official marketplace on third-party installs**

Anthropic's official plugin marketplace isn't added by Claude Desktop on a third-party (3P) install, and neither are Anthropic's other marketplaces. It can still end up on the device by a different path. Claude Code adds the official marketplace the first time that a user starts Claude Code in a terminal on that device.